**Getting better results after launch**

A developer-productivity specialist at a retailer has agents handling part of his company's engineering work. His worry is stagnation: the setup might perform the same in a year as on its first day, with nobody able to see what happens inside it.

Warp's Claude Marketplace listing speaks to this under "Continuously improve". Warp calls an orchestrated set of specialized agents a software factory, and it says teams can "Use built-in scorers, observability, and self-improvement agents to improve your factory with every run."

Three built-in pieces are named there. Scorers rate results, observability gives a view into what the factory is doing, and self-improvement agents are agents aimed at improving the factory itself. Warp's claim is that a team using them can improve its factory with every run.